When a script that reads or replaces the Claude Desktop configuration gets rate limited, it doesn't need to pick its own delay. The `429` response from `https://api.anthropic.com/v1/organizations/desktop_config` states the wait in seconds, and the script should send the request again after that interval. The number is in the `retry-after` response header. Rate limiting here reflects the Admin API's shared per-organization cap of 100 requests per minute.